Getting an MP4 out of a raw `.yuv` capture from the Zoom Video SDK for Linux takes one command. The input is described by its format (rawvideo), pixel format (yuv420p), size (640x360) and frame rate (30), and the video codec is set to libx264. The partner-built Zoom plugin's Linux guide, in anthropics/knowledge-work-plugins, runs this through ffmpeg:

```bash
ffmpeg -f rawvideo -pixel_format yuv420p -video_size 640x360 -framerate 30 -i video.yuv -c:v libx264 output.mp4
```